`/tasks/items/{taskId}` is the Zoom Tasks API path for a single task, with `{taskId}` standing for that task's identifier. According to the inventory in the partner-built Zoom plugin from Anthropic's knowledge-work-plugins repository, three methods apply to it. GET gets the task details, PATCH updates task fields, and DELETE deletes the task. Each has an OpenAPI operation ID:

```
GET    /tasks/items/{taskId}   getTaskDetail
PATCH  /tasks/items/{taskId}   updateTask
DELETE /tasks/items/{taskId}   deleteTask
```